An approval message to Claude Fable 5.2 should say exactly what you want done. When you ask the model to keep going, avoid a simple "continue," a "go," or a thumbs-up, and spell out the action. A specific reply looks like this:

```text
Yes, run the migration on the staging database
```

That reply names both the step, the migration, and its target, the staging database.